"How big is this going to be?" asks a release manager before she reads a word of a plan. She wants the number of files added, changed and deleted visible at the top.

The html-plan plugin has a `doc-changes` element for the size of the proposed change. It goes in the `<header>`, after the `h1`:

```html
<doc-changes new="5" changed="4" deleted="1"></doc-changes>
```

It displays like a diff stat: "Proposed · 10 files · +5 new · ~4 changed · −1 deleted". The numbers count files only. An attribute whose value would be zero is left out, so a plan that deletes nothing has no `deleted` attribute. The number of decisions is not written here either, because the page counts decisions itself.